Get Activity Summaries (`GET /v1/organizations/analytics/summaries`), a beta Claude API endpoint for Claude Enterprise organizations, does not report in real time. Its data typically becomes available with a 1-day lag, though the lag varies by query. Figures may also be revised by a few percent over the following days. When a request names a date that is too recent, the error states the latest available day. Calls require an API key with the `read:analytics` scope.